**Worked example: reading a finished batch in Go**

Suppose a batch of summarization requests, sent to the Claude Message Batches API with the Anthropic Go SDK, has finished processing. The goal is a map from each request's `CustomID` (the label assigned at submission) to its text. A map suits the job because results arrive in no fixed order and position says nothing about which request a result answers.

```go
texts := map[string]string{}

stream := client.Messages.Batches.ResultsStreaming(ctx, batch.ID, anthropic.MessageBatchResultsParams{})
defer stream.Close()
for stream.Next() {
    result := stream.Current()
    switch r := result.Result.AsAny().(type) {
    case anthropic.MessageBatchSucceededResult:
        for _, block := range r.Message.Content {
            if text, ok := block.AsAny().(anthropic.TextBlock); ok {
                texts[result.CustomID] += text.Text
            }
        }
    case anthropic.MessageBatchErroredResult:
        fmt.Printf("[%s] %s: %s\n", result.CustomID, r.Error.Error.Type, r.Error.Error.Message)
    case anthropic.MessageBatchCanceledResult:
        fmt.Printf("[%s] canceled\n", result.CustomID)
    case anthropic.MessageBatchExpiredResult:
        fmt.Printf("[%s] expired - resubmit\n", result.CustomID)
    }
}
if err := stream.Err(); err != nil {
    log.Fatal(err)
}
```

`ResultsStreaming` returns an iterator. `Next` advances it, `Current` yields one result, the deferred `Close` closes it, and `Err` is checked once the loop ends.

The type switch on `result.Result.AsAny()` covers the four possible outcomes: succeeded, errored, canceled and expired. Only the succeeded case fills the map. There, `r.Message` is the response, and its `Content` is a list of blocks. The assertion to `anthropic.TextBlock` selects the text blocks and skips any others. The remaining three cases print the `CustomID`, so the operator knows which requests produced no summary. An expired request should be submitted again.